**300 and 1,200 requests per minute**

An organization can send 1,200 read requests in a minute but only 300 create requests, a quarter as many, when it calls Anthropic's hosted agent harness. Both allowances are counted for the organization as a whole. Staying within them does not lift other controls: tier rate limits and organization spend limits remain in force. These numbers are the API rate limits of Claude Managed Agents.